**`defaultState` in `managedMcpServers` (Claude Desktop, third-party deployments)**

`defaultState` was added to remote `managedMcpServers` entries in Claude Desktop v4.29.0 (2026-10-27), for third-party deployments. Set to `off`, it provides a connector that stays out of each person's sessions until that person turns it on under Connectors in the + menu. The value also affects connectors that people already use: adding `off` to such an entry turns the connector off for everyone who has not switched it on.